A date-range slider sits beside the job history in a dry-cleaning chain's dispatch tool. A manager four pages into the list narrows the range to this week and gets a failed request. Changing rows per page at the same spot causes no trouble.

Both outcomes follow the paging rules of `GET /v1/sessions` in Claude Managed Agents (beta), where each job is a session. The `page` cursor marks a position in the results. If a `created_at` filter changes so that it excludes that position, the request returns a 400 error. The page size, `limit`, and the remaining filters are free to change between paginated requests. The sort direction, `order`, is not, because the cursor encodes it.

The simplest fix is to drop the cursor whenever the slider moves and request the list without `page`, while keeping the cursor for `limit` changes.